# Exercise with solution: embeddings for a professional publisher

**Problem.** A publisher is building RAG (retrieval-augmented generation, where retrieved passages feed a language model's answer) over three product lines: court opinions, market analysis, and a developer SDK's sample code. Some opinions run to 22,000 tokens. The analysts also use in-house shorthand that appears nowhere else. Which text embedding models from Voyage AI by MongoDB deserve a trial, and what should the team watch for?

**Step 1: consider the training data.** In-domain embedding quality generally improves when a model's training dataset is larger or more specific to the domain. That is a reason to trial specialized models.

**Step 2: match the lines.** `voyage-law-2` is optimized for legal retrieval and RAG, and `voyage-finance-2` for finance retrieval and RAG. `voyage-code-4` targets code retrieval and agentic coding applications. Note that the legal and finance models are listed in the previous generation, while `voyage-code-4` is in the latest.

**Step 3: check context lengths.** Voyage AI's text embedding, multimodal, and reranker models have a context length of 32,000 tokens, with a single exception: `voyage-law-2` stops at 16,000. A 22,000-token opinion is within the limit of a model like `voyage-4`, but it is over the limit of the legal model. The team must either split such opinions or trial a 32,000-token model on them.

**Step 4: address the shorthand.** Unique vocabulary is where customization can improve performance. The team should ask each provider under consideration what it offers for continued training on private data, or for specializing a model to a very specific domain.